Tomasz, a support lead, says "sure, I'll look at that" in four or five Slack channels a day, and by Thursday he has lost track of half of those promises. His sticky notes never survive the week.

Claude Tag, which is Claude working inside Slack, can keep that record for him in a channel that holds only him and Claude. He creates the channel and adds Claude with `/invite @Claude`. Whenever he agrees to something elsewhere, he has two ways to log it: forward the message in which he agreed to his own channel, or type a short note there saying what he committed to. Either one puts the promise into the channel's history, where Claude can track it. A weekly scheduled message asking Claude to read the channel then lists whichever commitments are still unfinished.